Teaching young people to make fundraising pitches was the goal that Briana Baker, a founder in one of Kindora's accelerator cohorts, brought to Justin Steele. He sat down with Claude Code at 9 PM that evening, had a working version by 1:30 AM, and presented it to the cohort in usable form the following morning. The software plays a program officer who poses challenging questions, after which Claude analyzes the transcript against a nonprofit sales training curriculum. It is Kindora's interactive voice tool.